**Claude's answers in my side-by-side test look weaker than I expected. My system prompt went through months of tweaking on OpenAI models. Could the prompt be the problem?**

It could be. A prompt adjusted that heavily has likely become well-tuned to OpenAI specifically. Anthropic's OpenAI SDK compatibility layer lets you point an official OpenAI SDK at the Claude API with a few code changes: base URL, key and model name. Before drawing conclusions from the comparison, consider reworking the prompt for Claude with Anthropic's Prompting best practices guide, then run the test again. The layer is primarily intended for this kind of job, testing and comparing model capabilities, and isn't considered a long-term or production-ready solution for most use cases.